**Q: I'm new to the Small Business plugin and can't remember skill names. What should I say to get the weekly marketing check, and can it repeat on its own?**

Plain requests are enough. The marketing-monday skill in Anthropic's Small Business plugin is meant for phrasings such as "how's marketing doing," "give me my Monday growth brief," or "set up a weekly marketing update." It is intended for moments when an owner asks how the business is growing rather than how it is paying its bills, and it covers both recurring and one-off growth checks. As for repeating, the skill offers once to run on a weekly cadence and sets that schedule up if you say yes.